`ccr_session_created`, `ccr_session_deleted`, `ccr_session_updated` and `ccr_session_tags_updated` are Claude Compliance API activity types for Claude Code sessions, where a session is one coding interaction with Claude. The first two mark creation and deletion, `ccr_session_updated` marks a change to the session's settings, and `ccr_session_tags_updated` means a value was set or changed for some tag keys or removed for others. GET `/v1/compliance/activities` reports tag changes on a Claude Code routine, which the apps also call a scheduled task, as `ccr_routine_tags_updated`.